**Q: I heard memory stores in Claude Managed Agents only work with the newest models. We're on `claude-sonnet-4-6` and `claude-haiku-4-5-20251001`. Do we need to upgrade?**

No, both are supported. Memory stores, the beta feature that gives agents persistent memory across sessions, work with these models:

- Fable: `claude-fable-5-2`, `claude-fable-5-1`, `claude-fable-5`
- Mythos: `claude-mythos-5-2`, `claude-mythos-5-1`, `claude-mythos-5`, `claude-mythos-preview`
- Opus: `claude-opus-5-6`, `claude-opus-5-5`, `claude-opus-5`, `claude-opus-4-8`, `claude-opus-4-7`, `claude-opus-4-6`, `claude-opus-4-5-20251101`
- Sonnet: `claude-sonnet-5-6`, `claude-sonnet-5-5`, `claude-sonnet-5`, `claude-sonnet-4-6`
- Haiku: `claude-haiku-5-5`, `claude-haiku-4-5-20251001`

That makes twenty model IDs, and your two appear in the Sonnet and Haiku rows.